**Questions and answers about the Pasteapp plugin in the Claude marketplace**

*I use Paste on my Mac all day and keep copying things out of my clipboard history into Claude by hand. Is there something that lets Claude reach it directly?*

Yes. The Claude marketplace lists a plugin called Pasteapp for this purpose. Its listing describes it as a "Local MCP server bridge for Paste", meaning a server that runs locally and connects Paste to AI tools over MCP. Through that bridge, the tools get access to two things: your Mac clipboard history and your pinboards. The listing names Claude Desktop, Claude Code, Cursor and Codex as tools that can be given this access, and it extends the description to other AI tools as well, so Pasteapp is not limited to Claude's own apps.

*Pasteapp has a "Verified" label in the Claude marketplace. That means Anthropic built it, right?*

No, Anthropic did not build it. The Pasteapp plugin is made by Paste Team ApS, whose website is https://pasteapp.io. "Verified" is the developer tier shown on the plugin's listing, and it describes the maker. The marketplace explains the tier this way: "Verified plugins come from developers whose identity Anthropic has verified." For Pasteapp, a local MCP server bridge that gives AI tools access to the Mac clipboard history and pinboards in Paste, the label tells you that Anthropic has confirmed who Paste Team ApS is. Authorship of the plugin stays with Paste Team ApS.

*Pasteapp's marketplace page shows just one tool, correct?*

Correct. Under the Tools heading, the Claude marketplace listing for the Pasteapp plugin has a single entry, `paste_status`, written in lowercase with an underscore between the two words. No other tool name appears in that list. Pasteapp is the local MCP server bridge from Paste Team ApS that gives Claude Desktop, Claude Code, Cursor, Codex and other AI tools access to Mac clipboard history and pinboards, and `paste_status` is the one tool its listing identifies by name.